`sources.enabled` is a read-only attribute of `anthropic_beta_claude_tag_slack_channel`, the Anthropic Terraform provider's resource for a Slack channel set up for Claude Tag. It reports the settings level that `enabled`, the Boolean for whether Claude is on, comes from. There is one nested attribute for each level: `default`, `slack_channel`, `slack_default`, `slack_grid_channel`, `slack_parent_channel` and `slack_workspace`.